Voice discovery, working out how a brand sounds from its approved writing samples, involves finding the voice traits and language patterns that recur and the places where the writing is inconsistent. In the Brand Tone Skills - Automations.app plugin on the Claude marketplace, the skill listed for this audit also keeps what it observed as evidence apart from what is only a guess. That skill is called brand-voice-audit.